**Q: I'm designing a table for local session records. The IDs look encoded, so can I pull the organization out of them? And can the workspace column be NOT NULL?**

Neither is safe. Each session from the Claude Compliance API's `GET /v1/compliance/apps/sessions/local` has `type` `"compliance_local_session"` and an `id` prefixed `clls_`. That `id` is unique within the parent organization, and you should treat it as an opaque string because its format may change without notice.

You don't need to parse it anyway: `organization_uuid` holds the UUID of the child organization the session belongs to. Make the workspace column nullable, since `workspace_id` (a tagged ID prefixed `wrkspc_`) is null for sessions not attributed to a workspace.